To make a file's content unretrievable through the API after a certain point, a developer can give the file an expiration. Setting one is optional. In Anthropic's changelog wording, it is "an optional expiration, after which the file's content can't be retrieved through the API." The feature is part of the Files API and arrived in the announcement that moved that API out of beta.